To keep legacy settings from staying cached after a Claude Enterprise organization leaves the Standard and Premium seat structure, employees start a fresh login. Signing out of Claude and signing in again, done after Anthropic has converted the organization to usage-based Claude Enterprise seats, guards against those cached older settings and refreshes the experience. That is the reason the Primary Owner, Owners and Users are all asked to log out and log back in.